`FROM_FLAG` and `FROM_KEY` are how Claude Code's privacy mod detects a `From` header, which it counts as a word declaring who is calling. The mod refuses tool calls that pair such a word with the user's email address. `FROM_FLAG` matches the flag form:

```
-H "From: ..."
```

`FROM_KEY` matches a quoted `"From"` key, but only after the word `headers`, so that a mail API's body passes.